Picking out declined requests after a Claude Message Batch ends takes two tests, applied in order: is the result's type `succeeded`, and if so, is its message's stop reason `refusal`? Each entry supplies a `result` for those tests and a `custom_id` that says which request was declined. In the Anthropic Python SDK, with `client` an `anthropic.Anthropic()` instance and `batch_id` the ended batch's ID:

```python
refused_ids = [
    entry.custom_id
    for entry in client.messages.batches.results(batch_id)
    if entry.result.type == "succeeded"
    and entry.result.message.stop_reason == "refusal"
]
```

The entries come from `client.messages.batches.results(batch_id)`.